Say ten outputs from a Claude API application were scored as wrong, and on reading them a developer finds that three were actually fine. A full eval pass has to wait until the scoring function is repaired, or the comparison would partly reflect which variant happens to suit what the scorer misses. Three in ten is past the limit for this failure spot-check, which is roughly one grader error in ten.